`notify-send` is the command that a Claude Code `Notification` hook uses for desktop alerts on Linux:

```json
{
  "hooks": {
    "Notification": [
      {
        "matcher": "",
        "hooks": [
          {
            "type": "command",
            "command": "notify-send 'Claude Code' 'Claude Code needs your attention'"
          }
        ]
      }
    ]
  }
}
```

It needs a desktop notification daemon, which headless servers, SSH sessions, and most containers don't have. If the command isn't found, install the `libnotify-bin` package on Debian and Ubuntu, or your distribution's equivalent.